**Worked Example: Writing and Reading Zoom Docs over MCP**

A user of the Zoom plugin for Claude (`partner-built/zoom-plugin` in anthropics/knowledge-work-plugins) wants planning notes saved as a Zoom Docs document and an existing document fetched as text. Both jobs go to the Zoom Docs MCP (Model Context Protocol) server.

The user's client lists the creation tool as `zoom-docs-mcp:create_file_with_content`. That prefix is a namespace some clients add in their interface, just as they may show `zoom-mcp:recordings_list`. The plugin's tool reference, based on the documented and observed tool surfaces of `https://mcp-us.zoom.us/mcp/zoom/streamable` and `https://mcp.zoom.us/mcp/docs/streamable`, holds the raw name `create_file_with_content` to be authoritative.

The notes are sent with these arguments:

```json
{
  "content": "# Planning notes\n- Draft the agenda",
  "file_name": "Planning notes"
}
```

Only `content`, a Markdown string, is required. The optional `parent_id`, a parent file or folder ID, is left out here, so the document goes under My Docs. A successful call returns `file_id` and `file_link`.

For the second job, `get_file_content` returns a document in Markdown format. It requires a single string, `fileId`, the unique identifier of the document file:

```json
{
  "fileId": "<document identifier>"
}
```

Each call has its own scope, or permission: `docs:write:import` for creating and `docs:read:export` for retrieving. Both were among the seven scope families advertised in the main Zoom MCP server's protected-resource metadata. The other five were `ai_companion:read:search`, `meeting:read:assets`, `meeting:read:search`, `cloud_recording:read:content` and `cloud_recording:read:list_user_recordings`.